**Claude Opus 5.6 works differently from 5.5. Can I adjust its style?**

*Since upgrading, it seems to read more sources, write shorter answers, and jump into tools without a plan. Am I imagining it?*

All three are known differences from Claude Opus 5.5, and prompts can adjust them.

- **Research:** With search or document tools, Claude Opus 5.6 might read more, sometimes more than the task needs. If costs rise, ask it to keep research focused.
- **Writing:** Claude Opus 5.6 is more concise, and in rare cases too terse for detailed work such as legal review. Ask for full detail there.
- **Plans:** In agentic coding, it might call tools before saying what it plans. Ask for progress updates if users need the plan first.

Apply these prompts in new conversations, because editing earlier turns can trigger a 400 error on Claude Opus 5.6.